Starting with teams at work, and widening access only after further evaluation and testing, was the phased plan Anthropic set out on September 11, 2025. Anthropic's stated aim was responsible deployment of a capability that brings new safety considerations, one it had designed for usefulness in work settings while avoiding sensitive conversations and topics. The capability in question was memory in the Claude app, which lets Claude remember projects and preferences.